**Can't find the cookie import switch in Claude admin settings. Where is it, and is a change instant?**

On Claude Team and Enterprise plans, go to **Organization settings > Capabilities** and look under **Built-in browser** for **Import cookies from other browsers**. That switch allows or blocks bringing cookies and site data from another browser into Claude's built-in browser. If it's missing, check whether **Built-in browser** itself is off, since the import setting is shown only while the built-in browser is on.

A change isn't always instant. A Claude desktop app that is already running can take as long as an hour to receive it.